So that all skills in the `ai-governance-legal` plugin of Anthropic's `claude-for-legal` repository work from one common understanding of a company, that understanding is gathered once and stored in the plugin config. It covers the company's red lines for AI use cases, the regulations that really reach it, its place in the AI supply chain and the local standard for a good impact assessment. Gathering and recording this is the stated purpose of the `cold-start-interview` skill.